An event handler for Claude Managed Agents that switches only on an event's type discards useful details. The reason a session went idle is in the payload of `session.status_idle`, under `stop_reason`. The token counts of a model request are in the payload of `span.model_request_end`, under `model_usage`. How much conversation history was squeezed by summarization is in the payload of `agent.thread_context_compacted`, under `pre_compaction_tokens`.